**Ordering food online through Claude**

For online food ordering and delivery inside Claude, the Claude marketplace carries an entry that claims to bring "India's largest food ordering experience directly into Claude." That claim comes from the listing itself, which also calls the service fast and easy. The service is Zomato, and the integration that makes it reachable from a Claude conversation is called the Zomato MCP server.